**Worked example: a Texas tick of the state Medicaid policy crawl**

This walkthrough applies the instructions in `state-policy/CRAWL.md`, from the fraud-detection skill of Anthropic's healthcare plugin (anthropics/healthcare). A tick is one pass of the crawl loop and covers one state.

Suppose Claude reads the checklist `STATES.md` and the first row marked `[ ]` is Texas. Texas becomes this tick's state. Had there been no `[ ]` row at all, the crawl would be finished and the loop would stop.

While searching for the index, Claude looks for `TMHP`, the name pattern listed for Texas. The same list gives `eMedNY` (NY), `Medi-Cal` (CA) and `AHCA` (FL), plus `HHSC`, `DMAS`, `MassHealth`, `TennCare` and `AHCCCS`.

With links collected, Claude writes the config. The lowercase 2-letter naming rule makes it `tx.json`, placed next to `ny.json` and given the same fields: `name`, `kind:"state-policy"`, `state`, `index`, `fetchVia`, `out:"policy/<st>"` and `docs:[{title, detector, url, pp}]`.

Next comes the checklist. The Texas row changes from `[ ]` to `[x]` and receives the index URL, the PDF count and a one-line note. The instructions' own sample note concerns this portal: "TMHP portal, login-gated for fee schedules but manuals are public".

Finally, Claude commits the config and `STATES.md` together. The message template is:

```
state-policy: add <ST> scraper config
```

For Texas that reads `state-policy: add TX scraper config`. The commit is not necessarily pushed right away, since pushes happen every ~5 states or when the crawl is stopping.